# Worked example: what happens during a seeded session create call

A developer using Claude Managed Agents (beta) wants an agent to list its working directory as soon as the session exists. A session is an agent instance within an environment, and the `initial_events` parameter carries events to send at creation. The Python SDK call, given a `client`, an `agent` and an `environment`, is:

```python
session = client.beta.sessions.create(
    agent=agent.id,
    environment_id=environment.id,
    initial_events=[
        {
            "type": "user.message",
            "content": [
                {"type": "text", "text": "List the files in the working directory."}
            ],
        },
    ],
)
```

By the time this returns, the message has been validated, stored and given an ID by the server. The effect is identical to posting it to the send events endpoint right after creation, and that endpoint's content rules apply. Several events would be persisted in the order listed. The response doesn't echo the message, so confirming it means iterating `client.beta.sessions.events.list(session.id)`.

Suppose the developer now extends the list. Each variation has a defined result:

1. **Adding one `user.define_outcome` event with a `rubric`.** It is accepted under the same conditions that govern sending one to an existing session.
2. **Leaving the `rubric` off that event.** The request fails with 400.
3. **Adding a second `user.define_outcome` event.** This also gives 400, since only one is allowed.
4. **Sending two messages with 60 file-sourced `document` content blocks each.** The limit of 100 covers the whole list, so the total of 120 produces 400 even though each message alone is under 100.
5. **Growing the request body past 32 MB.** The status is 413 instead of 400.